Ten minutes after an automotive supplier's script moved a claude.ai project to another cost center, a manager opened the spend report, saw no sign of the new code, and filed a bug against the script.

The script may be fine. Project tags, the Claude Enterprise labels by which usage and cost are grouped, don't reach reports immediately: a change can take some hours to appear there. To confirm the change, the developer can read the project's tags through the Admin API (beta). In the Python SDK:

```python
import anthropic

client = anthropic.Anthropic()

project_tags = client.beta.organization.apps.projects.tags.retrieve(
    "claude_proj_01KGp4eZNug9ri4kE35RSppq"
)

for key, value in project_tags.tags.items():
    print(f"{key}: {value}")
```

If the new value is there, the manager can look again later. Earlier usage still counts toward the value that the project had when the usage occurred.